**Worked example: matching a presentation task to the tools of PowerPoint (By Anthropic)**

Suppose someone on a Mac wants Claude to revise an existing deck: replace an outdated slide with a new one and produce a PDF. PowerPoint (By Anthropic), an extension in the Claude marketplace, covers this kind of job, since it lets Claude control Microsoft PowerPoint on macOS for creating presentations, managing slides and editing content.

**Permission comes first.** The extension drives PowerPoint by means of macOS AppleScript automation. It requires the user's explicit permission, given through macOS security prompts, before it accesses Microsoft PowerPoint.

**Each part of the request then corresponds to a tool**, one of the extension's named operations:

1. Opening the existing deck corresponds to `open_presentation`. A deck started from nothing would correspond to `create_presentation` instead.
2. Checking what the outdated slide holds corresponds to `get_slide_content`.
3. Removing that slide corresponds to `delete_slide`, and adding its replacement to `add_slide`.
4. Filling in the new slide draws on `set_slide_title` for the title, `add_text_to_slide` for the text and `insert_image` for a picture.
5. Keeping the changes corresponds to `save_presentation`.
6. Producing the PDF corresponds to `export_pdf`.
7. Finishing with the deck corresponds to `close_presentation`.

Steps 1, 5, 6 and 7 involve the presentation-level tools, which are `create_presentation`, `open_presentation`, `save_presentation`, `export_pdf` and `close_presentation`. Steps 2 to 4 use all six slide and content tools: `get_slide_content`, `delete_slide`, `add_slide`, `set_slide_title`, `add_text_to_slide` and `insert_image`.